**Q: Realized Gains & Losses in TRES Finance has the type code REALIZED_GAINS, correct?**

A: No. The Report Analysis Playbook in the TRES Finance plugin's `tres-report-analyzer` skill pairs Realized Gains & Losses with `EXTENDED_RAW_TRANSACTIONS`. Its pairings of report names and type codes include:

- Ledger Reconciliation: `RECONCILIATION_LEDGER`
- Asset Roll Forward: `ASSET_ROLL_FORWARD`
- Cost Basis Roll Forward: `COST_BASIS_ROLL_FORWARD`
- Realized Gains & Losses: `EXTENDED_RAW_TRANSACTIONS`
- Asset Balances: `RAW_BALANCES`
- Historical Balance Format: `HISTORICAL_BALANCE`
- Asset Balances V2: `RAW_BALANCES_V2`
- Asset Balances - Archives: `ARCHIVED_BALANCES`

Some codes mirror the report name, but several do not, and the Ledger Reconciliation code puts the words in the opposite order from the name.